**New bucket name, new Terraform folder**

Starting fresh is the way out for a bucket that has never passed **Test setup** and has roles with fixed names, since role edits don't help. Delete its storage destination, then go through **Connect storage** with a new bucket name and the file or values the dialog supplies. Terraform needs a new folder, with no apply in the old one. Later, the old roles can go if no other bucket uses them, followed by the unused bucket. In Enterprise Frontier Safeguards (EFS, beta), names such as `anthropic-efs-ingest` on such a bucket point to an earlier setup file.